**The `prompt` argument in the Claude Agent SDK quickstart agent (Python)**

`prompt` is the argument to `query` that states what you want Claude to do. The Claude Agent SDK quickstart agent starts with a prompt asking it to review `utils.py` for crash-causing bugs and fix them. Once that agent works, you can reuse it for a different job by replacing only this string and leaving the options alone:

```python
import asyncio
from claude_agent_sdk import query, ClaudeAgentOptions


async def main():
    async for message in query(
        prompt="Add docstrings to all functions in utils.py",
        options=ClaudeAgentOptions(
            allowed_tools=["Read", "Glob"],
            permission_mode="acceptEdits",
        ),
    ):
        print(message)


asyncio.run(main())
```

Two more prompts to try are "Add type hints to all functions in utils.py" and "Create a README.md documenting the functions in utils.py".